**We chat on Claude Fable 5.1 and want a separate model to run on-demand compaction. Any trap?**

One. The Claude API's on-demand compaction (beta `compact-2026-09-04`; confirm your platform and model support it) lets the request name a different supported model, and its summarizer always reads the earlier thinking. The trap concerns the turns you keep after compacting. Their `thinking` stays valid only if every compaction request made since that thinking was produced ran on a model with preserved thinking.

A single compaction on a model without it is enough to break that condition. Choose a summarizer that is supported for the beta and has preserved thinking. That group currently covers Claude Fable 5.2 and 5.1, Claude Mythos 5.2 and 5.1, Opus 5.5+, Sonnet 5.5+ and Claude Haiku 5.5.